Bad news greets the developer of a pottery-class booking service when she opens the Claude Console: her connector's row reads **Not approved**. She wonders whether that closes the matter for good and how to learn what went wrong.

The decision isn't final. The label sits in the **Sign-up with Claude** column and reports Anthropic's review for sign-up from your connector, the Signing in with Claude beta feature that shows a **Continue with Claude** dialog box to people adding a connector. To find out why, she contacts [Anthropic support](https://support.claude.com/en/articles/9015913-how-to-get-support). She can then request the review again, from the organization's default workspace, with **Submit for review** under **Connectors** on the OAuth app's **Settings** tab. The new result isn't emailed either, so she checks the same column.